**I assumed self-hosted Claude Managed Agents would send the usual OAuth extras to our token endpoint automatically. What does it actually send?**

Less than you assumed. With the `oauth_exchange` credential supplier, the `exchange` block names your OAuth token endpoint, and by default the server sends that endpoint two things only: `grant_type` and the assertion (the signed statement, usually a JWT, that your callback returned).

```yaml
exchange:
  token_url: "https://login.example.com/oauth2/token"
  grant_type: "urn:ietf:params:oauth:grant-type:jwt-bearer"
```

When the endpoint requires more, add `client_id`, `scope`, `params`, or `auth` to `exchange`, under `inference.credentials` in the settings file. The Configuration reference for the self-hosted server gives their values. The access token that comes back is what the server sends to your model gateway.